A developer building an internal admin dashboard for an architecture firm hits a failing request that he can't resolve. The dashboard manages Claude's Slack configuration, and on failure it logs only the HTTP status. His draft message to support says "I got an error around noon."

The dashboard calls the Claude Tag API, a beta for Claude Enterprise organizations only that uses `anthropic-beta: experimental-claude-tag-2026-10-21`. When contacting support about a failed request to it, he should quote the `request_id`, which is found in the response body.

His logging discards the body, so he changes it to save `request_id` for every failure. He also logs `error.details.error_code`, a code the response can hold where one status has several causes. That code may point to a fix he can apply himself, and with no code he goes by the status. If he still needs help, the `request_id` goes into the support message.